# Design note: a productivity dashboard on Claude Code usage data

The dashboard draws on the Claude Code Usage Report, the Claude API's beta endpoint `GET /v1/organizations/usage_report/claude_code`, which supplies daily aggregated records of Claude Code use in an organization.

**Row label.** Each row is labeled from `actor`. For a person, the object is `{"email_address": "user@example.com", "type": "user_actor"}`, so the email address is the label. The code checks `type` first, because an `"api_actor"` (an API key) carries `api_key_name` instead.

**Output columns.** These come from `core_metrics`: `num_sessions`, `commits_by_claude_code`, `pull_requests_by_claude_code`, and the pair `added` and `removed`, which are nested inside `lines_of_code`. A sample record shows 15 sessions, 8 commits, 2 pull requests, 342 lines added and 128 removed, a net change of 214 lines.

**Acceptance panel.** `tool_actions` is a map whose keys are tool types. Every value counts the tool action proposals that the user `accepted` and `rejected`. The dashboard computes the rate itself as accepted divided by accepted plus rejected:

| Key | `accepted` | `rejected` | Computed rate |
|---|---|---|---|
| `edit_tool` | 25 | 3 | 89% |
| `multi_edit_tool` | 12 | 1 | 92% |
| `notebook_edit_tool` | 5 | 2 | 71% |
| `write_tool` | 8 | 0 | 100% |

Because the field is a map, the panel iterates over whichever keys a record contains. The four above are those in the sample record.

**Environment filter.** `terminal_type` names the terminal or environment where Claude Code was used, such as `"iTerm.app"`. It is a string, so the filter builds its options from the values that it finds in the data.